`X-Zoom-RTMS-Stream-Id` and `X-Zoom-RTMS-Signature` are the two headers that the Zoom plugin's low-level RTMS connection example, in Anthropic's knowledge-work-plugins repository, sets when it opens the signaling WebSocket to `server_urls`:

```javascript
const signalingWs = new WebSocket(server_urls, {
  headers: {
    'X-Zoom-RTMS-Stream-Id': rtms_stream_id,
    'X-Zoom-RTMS-Signature': signature
  }
});
```

The first holds the stream ID from the webhook payload. The second holds the HMAC-SHA256 signature that the app computed with its client secret.